# How to Repoint an Existing Application at Claude Sonnet 5

An application written for an earlier Claude model needs several adjustments before it calls Claude Sonnet 5, which is a legacy model (Claude Sonnet 5.6 is the current Sonnet). Work through these steps in order.

**1. Set the identifier for your platform.** Most platforms take the plain form `claude-sonnet-5`: the Claude API, Claude Platform on AWS, Microsoft Foundry, and Claude Models on Google Cloud in both its Google managed and Anthropic managed versions. The two Bedrock options add prefixes. Amazon Bedrock expects `anthropic.claude-sonnet-5`, and Amazon Bedrock (bedrock-runtime) expects `global.anthropic.claude-sonnet-5`.

**2. Delete the sampling parameters.** Search your request builders, shared defaults and wrapper libraries for `temperature`, `top_p` and `top_k`. Claude Sonnet 5 answers with a 400 error when any one of the three is set.

**3. Revisit how you control thinking.** Earlier models offer extended thinking, a manual mode in which the developer sets `budget_tokens`. Claude Sonnet 5 uses adaptive thinking, in which the model itself determines how much thinking a request deserves. Adaptive thinking is on by default for Claude Sonnet 5, so you do not need to enable it.

**4. Pick an effort level per workload.** The `effort` parameter is how you steer thinking depth on Claude Sonnet 5. Leave it unset and you get `high`, on both the Claude API and Claude Code. An application with separate paths, such as ticket tagging and multi-file code analysis, can assign each path its own level.

**5. Send a test request from every path.** This reveals any leftover sampling parameter as a 400 error before users encounter it.